A bakery chain's scheduling assistant only needs to read staff shifts, but the rostering service issued it an all-access key. The developer hopes that tightening the agent's configuration will make the key read-only.

It won't. The security settings of Claude Managed Agents (beta) do not limit a key's permissions. Those have to be reduced at the service that issued the key, so the fix belongs in the rostering service: narrow the key there to what shift lookups require.

The same boundary applies to other pieces the chain owns. Managed Agents settings do not secure your custom tools, your MCP servers, or your self-hosted infrastructure. If the bakery runs its own MCP server or writes its own tools for the assistant, securing them is the chain's work.